# SDK client or Console destination: two sides of Claude tracing compared

OpenTelemetry spans, the steps of a trace, can come from the Anthropic SDK in your application or from the Claude API, which sends them to a destination. The two sides are configured separately.

**Content mode.** This setting determines whether spans include model prompts and responses. A destination receives its mode when you add it in the Console. An SDK client receives its mode through SDK configuration.

**Spans produced.** Consider the Messages tool runner, the SDK helper that runs your tools and sends Claude the results. The SDK emits `anthropic.messages.tool_runner`, `anthropic.custom_tool_use`, and each request's `anthropic.messages.create` client span, so these require SDK tracing. The identically named server span inside each client span comes from the API.

**Content limit in the SDK.** Full content, the mode that includes prompts and responses, has a size limit per span. The SDK setting is `traces.max_content_bytes`. Go uses `option.WithOpenTelemetryTracesMaxContentBytes()`, C# uses `Traces.MaxContentBytes`, and PHP, Java and TypeScript use `traces.maxContentBytes`.

**HIPAA or FERPA restrictions.** If your organization has such a data-handling restriction with Anthropic, it applies to destinations. They export metadata only, whatever their mode, and they drop refusal categories, `user.id`, and batch requests' `custom_id`. SDK spans are unaffected.

**Zero data retention.** Full content is still allowed. Exported content from Messages API requests exists only in the API's memory until it is delivered to the destination. Claude Managed Agents isn't eligible for zero data retention, and OpenTelemetry leaves its retention as it is.